# How to Add a New Feed to reg-feed-watcher

The reg-feed-watcher skill in the regulatory-legal plugin of Anthropic's claude-for-legal repository comes with a Regulatory Source Catalog of feed options. A regulator or publisher missing from that catalog can be added in four steps.

**1. Find a feed URL.** Try the paths `/rss`, `/feed` and `/news.rss` on the site. Another approach is to view the page source and search for this tag:

```html
<link rel="alternate" type="application/rss+xml">
```

The catalog's law firm entries show how results vary. Covington & Burling's blogs InsidePrivacy, Global Policy Watch, Inside Global Tech and Inside Tech Media are WordPress-style sites with a standard `/feed` endpoint, which should be verified blog by blog. Hogan Lovells has per-practice sub-feeds at `https://www.hoganlovells.com/en/rss`. For WilmerHale and Wilson Sonsini, no consolidated public RSS was located, and email subscription is their primary channel.

**2. Validate the URL.** Confirm that it returns XML or JSON, either in a browser or with `curl`, as in this check of the Hogan Lovells address:

```
curl https://www.hoganlovells.com/en/rss
```

**3. Record it.** Open the user's regulatory-legal CLAUDE.md and add the entry under **Feed configuration → Direct regulator feeds**. Include the source name, URL, format and what it covers.

**4. Handle the no-feed case.** When the search finds nothing, list the publisher under **Sources without feeds** and decide among manual, email and change detection. Manual checking uses the skill's "manual entry" path. Email forwarding depends on a Gmail/Outlook MCP integration, and web-page change detection is not currently built in.